**I've used Claude in chats for a while and I'm used to re-explaining how we do things. My coworker corrected Claude Tag in our channel last week. Does that help only her, or do I benefit too?**

You can benefit too, if her correction was saved. Claude Tag keeps notes about how a channel works, and the saved corrections of everyone in that channel add to those notes. Your coworker's saved correction and yours both build up the same record of how the channel operates. This is one reason to keep work in the channel it belongs to: what Claude learns there helps everyone in the channel. It is also a reason to correct Claude Tag as it works.